**Q: I've used the Rust SDK for a while and now need to script our organization's telemetry destinations. Is full create/read/update/delete covered?**

It is, through the beta accessor `client.beta().organization().telemetry_destinations()` in the Anthropic Rust SDK.

Three methods return a `BetaTelemetryDestination`: `create(TelemetryDestinationCreateParams)` sends `POST /v1/organizations/telemetry_destinations`, `retrieve(TelemetryDestinationRetrieveParams)` sends `GET /v1/organizations/telemetry_destinations/{destination_id}`, and `update(TelemetryDestinationUpdateParams)` sends `POST` to that `{destination_id}` path.

`list(TelemetryDestinationListParams)` sends `GET /v1/organizations/telemetry_destinations` and returns `Page<BetaTelemetryDestination>`. `delete(TelemetryDestinationDeleteParams)` sends `DELETE /v1/organizations/telemetry_destinations/{destination_id}` and returns a `BetaDeletedTelemetryDestination`. Creating and updating are both `POST` calls, and only the update path includes `destination_id`.

```rust
// params: TelemetryDestinationCreateParams
client.beta().organization().telemetry_destinations().create(params).await
```